The backend of a ski-resort conditions app is TypeScript, and its maintainer wants Claude to read lift-status pages in a real browser. He also wants the browser released even if a run throws partway through.

Anthropic's TypeScript SDK offers the browser toolset in beta, used with a driver that operates the browser. `ExampleBrowser` and `example-browser-provider` are made-up stand-ins for a real provider's class and package.

```typescript
import Anthropic from "@anthropic-ai/sdk";
import { ExampleBrowser } from "example-browser-provider"; // made-up provider

const client = new Anthropic();
const browser = new ExampleBrowser();
try {
  const runner = client.beta.messages.toolRunner({
    model: "claude-opus-5-6",
    max_tokens: 1024,
    tools: [browser],
    messages: [{ role: "user", content: "Open example.com and tell me its heading." }]
  });
  for await (const message of runner) {
    console.log(message);
  }
} finally {
  await browser.close();
}
```

The runner never closes the toolset, which is why `browser.close()` sits in `finally`. This client targets the Claude API, and another supported platform needs its own SDK client.